**Is the egress gateway a standalone Kubernetes install, or does it need my existing self-hosted Claude Managed Agents deployment?**

It builds on the deployment that you already have. The steps for `cma-egress`, the proxy between your sandboxes and the internet, reuse that deployment's `REGISTRY`, `TAG`, and `PLATFORM` variables and both of its values files, `cma-server-values.yaml` and `cma-values.yaml`. Run the commands from the top directory of the installed release's archive, and make sure that you have OpenSSL 3.0 or later.

If a tool such as Argo CD manages the deployment, switch off its automated sync before you begin. Left on, it can undo your changes and restart what you stop. Keep it off until everything runs again and the tool's source matches what you deployed.